A product manager for an online coding bootcamp is writing the specification for live classes on iPhone. Instructors should lead the call and students should simply attend, and she wants to know where in Zoom that distinction is looked up.

For the variable that carries it, the lookup is not in Zoom. The iOS Meeting SDK reference in the partner-built Zoom plugin (anthropics/knowledge-work-plugins) lists `ZOOM_ROLE` as a required variable that sets the signature role, and it gives the origin of the value as "App business logic". The app's own rules decide between two values:

- `0` means attendee
- `1` means host

Her specification therefore states the rule directly: instructors get `1` and students get `0`. She also notes that the same reference lists a separate host authorization token, `ZOOM_ZAK`, as needed for a host start.